**Q: Possible values of `resultType` in MCP?**

The Model Context Protocol (MCP) 2026-07-28 schema describes them with the `ResultType` type, which indicates the type of a `Result` object so that the client can work out how to parse the response:

```ts
ResultType: "complete" | "input_required" | string
```

Two values are named. `"complete"` means that the request completed successfully and that the result contains the final content. `"input_required"` means that the request needs additional input before the client retries it. Because the union ends with plain `string`, the type is not closed to those two literals, so a client's type definition should not be a strict two-value enum. When your client reads `"resultType": "complete"`, it can take the result as the final content for that request.